When Claude Code's PR Steward waits instead of starting automatically on a person's GitHub pull request, a setting may be the cause, and a `@claude steward` comment gets it started. This applies in three situations: the repository is set to **Manual**, your own PR Steward option is **Off**, or your own option is **Only when tagged**. The advice covers people's pull requests; those opened by bots have their own conditions.